# Worked Example: Revising a Vague Prompt for Claude

Dana manages a community sports center and wants Claude, Anthropic's AI model, to draft an announcement. Her first prompt (the instruction she writes for Claude) is one line:

```text
Write the announcement about the pool.
```

**Step 1: Read it as a new hire would.** The Claude Help Center suggests treating Claude like a contractor who was just hired. Handed Dana's sentence, such a person would have to ask which pool, what happened to it, and who will read the announcement.

**Step 2: List what Claude cannot know.** Claude has no context about Dana, her task, or her organization. It doesn't know that she runs a sports center, that the pool is closing for repairs, or that many members are families with children in swimming lessons.

**Step 3: State exactly what is wanted.** Effective prompt design means giving Claude very specific instructions about precisely what it should do. Dana rewrites the request:

```text
I manage a community sports center. Our indoor pool will be closed
from March 3 to March 14 for tile repairs. Many members are families
whose children take swimming lessons here.

Write an email to members of about 120 words. Give the closure dates
in the first sentence, explain that missed lessons will be rescheduled
for April, and mention that the gym stays open. Use a friendly tone
and include a subject line.
```

**What changed.** The first paragraph of the revision supplies the missing background: who Dana is, what the organization does, and why the message is needed. The second paragraph defines the job by naming the format, the length, the points to include, the opening sentence's content, and the tone.